Whom should a developer at a pest-control franchise email to get credentials? She is building a script that lists the company's Claude plugins and uploads new versions of a site-visit report plugin, and she has nothing to authenticate with yet.

Calls to the Plugins API use a scoped Enterprise Admin API key, and the primary owner of the Claude Enterprise organization is the person who creates it. Her request goes to the primary owner and should name the scopes that the script needs. `GET` endpoints, such as `GET /v1/organizations/plugins`, accept `read:plugins`. `POST` and `DELETE` endpoints, such as `POST /v1/organizations/plugins/{plugin_id}/versions`, accept `write:plugins`. Some endpoints also accept other scopes.

The organization type matters too. The Plugins API is available to Claude Enterprise organizations only. It is not available to Claude Platform (Claude Console) organizations or to organizations with HIPAA readiness enabled.